**Q: How many ways are there to hook MongoDB up to a Claude Managed Agent, and which should I pick?**

The Claude Cookbook guide to MongoDB Atlas and Claude Managed Agents (June 22, 2026) describes three and recommends Path A:

- **Path A, host-side custom tool:** your process runs the queries. It is the lightest pattern and keeps the credential fully host-side.
- **Path B, pymongo inside the sandbox:** this is only for self-hosted sandboxes, because on a cloud sandbox the connection string would land in session history.
- **Path C, self-hosted MongoDB MCP server:** it gives the broadest query surface, at the cost of running a server.

The stated goal is that the MongoDB credential never enters the agent context, a cloud sandbox's environment, or a file the agent can read. When in doubt, stay on Path A.